Priya organises a monthly developer meetup and wants a competitive session in which AI agents play a game. She worries that she would have to stand up a scoreboard, a control page and the networking separately.

Agent Battle, in Anthropic's GitHub repository anthropics/cwc-workshops, is a 45-minute hands-on workshop on Claude Managed Agents. Each participant configures an agent, and Anthropic's cloud runs it and drives a local Minecraft bot over MCP, the protocol through which the agent calls the bot's tools. Most diamonds wins.

The infrastructure she needs is the event server in `agent-battle/event`. It is one process that provides the leaderboard, the admin panel, the API, a Minecraft-wiki MCP server and the relay to participants' bots. She deploys that single process. Agent Battle is a workshop demo, is not maintained, and is not an official Minecraft event.